A solo practitioner spends most of her working day in Claude, drafting letters and organizing case notes. When a point of law comes up, she wants to ask about it in the same place and get an answer that shows what it rests on, since she cannot pass an unsupported statement to a client.

Legora, a plugin listed on the Claude marketplace, addresses this need. Its listing describes it as a way to bring Legora's legal intelligence into Claude, and summarizes its purpose as: "Ask legal questions and get grounded answers with citations." The citations matter for her work because they give her something to check. To start using it, she opens the Legora page on the Claude marketplace and selects "Add to Claude," which opens in a new tab.